When a dog-grooming appointment site goes live with a new version, its GitHub Actions deploy job asks Claude to summarize the release. The owner currently approves releases with a thumbs-up in the team chat, and wants the job's Claude API access to depend on a real sign-off.

Workload Identity Federation (WIF) can tie access to a GitHub deployment environment. Under WIF, the job swaps its GitHub identity token for a short-lived Anthropic access token, provided a federation rule matches the token. Environment-gated deployments carry a `sub` claim shaped like `repo:<owner>/<repo>:environment:<name>`, so a deploy job's rule should match the production environment:

```json
"match": {
  "subject_prefix": "repo:your-org/your-repo:environment:production"
}
```

The second half of the setup happens in GitHub: the owner gates the `production` environment with required reviewers. The rule pins the environment's name, and the reviewers control which runs enter it.